Someone reading the audit events returned by the Compliance API's `GET /v1/compliance/activities` endpoint can learn what a Claude Code credential is called and how it is configured, yet cannot recover the secret from those events, because secret material is never included. The secret is held in an object whose job is to supply the values that the agent proxy injects into requests from Claude Code sessions to approved external services. That object is the agent proxy credential, and each one is part of an agent proxy profile.